**Q: I've built a few MCP features now and I keep second-guessing myself. How do I decide whether something should be a tool, a resource, or a prompt?**

Ask who should control it. In the Model Context Protocol (MCP), each of the three primitives has a different controller, and that tells you when to use which. Tools are model-controlled, so choose a tool when the model should be in charge, as with editing a document. Resources are app-controlled, so pick a resource when your application should be in charge of read-only data. Prompts are user-controlled, so use a prompt when the person should be in charge of invoking ready-made instructions, such as a document formatting workflow. In short, the model maps to tools, the app to resources, and the user to prompts.